**Q: My manager wants fast mode switched on for our Claude API service this week. What should I find out before I say yes?**

Fast mode, controlled by the `speed` field on a request, runs the same model faster for more money. Read the current fast mode documentation for three answers: what it actually speeds up, what its price multiplier applies to, and what it can't be combined with. These tell you whether it targets the wait your users feel, how the bill will move, and whether it conflicts with features you already use. After that, measure it on your own workload, because the seconds saved depend on the model, the task, traffic load, time of day and the network.